**Opus 4.7 support in the Claude Agent SDK for TypeScript**

Opus 4.7 became available in the Claude Agent SDK for TypeScript with version 0.2.111. The release note for 0.2.111 announced the model and stated that this version of the SDK was required in order to use it. An application on an SDK release older than 0.2.111 therefore did not meet the stated requirement for Opus 4.7.